The cost spreadsheet for a sailing school's exam generator has an empty cell labeled "resends." Each request includes a long seamanship handbook that the developer caches, and he has assumed that resending a declined question to a different model won't mean paying for that cache a second time.

For Claude Message Batches, which run Messages API requests asynchronously, the assumption is wrong. A request that a safety classifier declines in a batch comes back as `succeeded` with the stop reason `refusal`, and it carries no credit token. Without that token, no fallback credit exists to apply to the retry. When the question goes to another model, the retry pays to write any prompt cache again, handbook included.

The cell should therefore include the cost of writing the cache again. Resending is also the school's own job, because batches have no server-side fallback.